**Q: Claude at Bristol Myers Squibb is just for the programmers, correct?**

That understates it. Developers and data scientists at Bristol Myers Squibb (BMS) were the first group, receiving Claude Code, but BMS expanded its rollout as Claude Code was adopted. Anthropic's case study lists 30,000+ employees as having Claude access, which is all of them. It also says that BMS planned to bring Claude Cowork to all 30,000+ employees. The Cowork rollout was described as a plan when the case study was written, and not as a finished deployment.